A developer-tools company attached a code-hosting server to its issue-sorting agent and saw each run get pricier, though the agent barely touches what the server offers.

Deferring the server's toolset is the lever to try. Anthropic measured a 20-issue triage job on Claude Sonnet 5 with a public GitHub MCP server attached through the MCP connector. Three runs with the toolset deferred cost $0.56 per run against $0.70 for three runs with it loaded, a 20% saving. Both arms answered 17, 16 and 16 issues correctly.

Behavior did differ. Loaded runs each called the server's `issue_read` tool 3 or 4 times, while deferred runs called none of the server's tools, and the requests in this measurement contained no tool search tool. If the company's agent relies on one of the server's tools, it should verify that those calls still happen after deferring the toolset.